**We have a `check_with_oncall` tool that pages an engineer before the agent restarts a database. After switching on async tools, is that still a real safeguard?**

Not by itself. Async tools in Claude Managed Agents let the agent keep working while calls are open, so an approval holds only its own call. A custom tool that asks a person behaves the same way: while `check_with_oncall` waits for the engineer, the agent's other work goes on, and nothing blocks the restart.

Guard the action itself, in one of two ways. Set `always_ask` on the tool that performs the restart, so that this call waits for a confirmation. Or check the approval inside your own code that performs the restart, and refuse to proceed without it. If all work must stop while a person decides, create the session without async tools.